An engineering director is preparing a talk for her teams, who fear that adopting AI coding assistants means trading safety for speed. She looks for a security vendor's stated position on whether both are possible.

Semgrep, the cybersecurity company profiled in an Anthropic case study, aims to ensure that AI accelerates software development while maintaining security, benefiting the entire software industry with both speed and safety.

Two pieces of work carry that aim. The first is an open-source Model Context Protocol (MCP) tool that enables AI assistants like Claude to scan their generated code for vulnerabilities before delivering it. The second is a set of organizational memory features, in development at the time of the case study, that learn from developer comments and decisions to understand non-obvious facts about a codebase.